A thinking block can vanish silently on the Claude API: a model unable to read the block drops it without returning an error. For that reason, a test of kept thinking after compaction (beta header `compact-2026-09-04`) should stay on one model from the first message to the last request, and that model must run the preserved-thinking prefix check, which compares returned thinking with the conversation. The earliest model to perform this comparison is Claude Fable 5.1, whose ID is `claude-fable-5-1`.